**Q: When the server-side text editor fails, do I get a message I can log, or only a code?**

You always get a code, and you may get a message too. In a Claude Messages API response, a `text_editor_code_execution_tool_result_error` has an `error_code` and an `error_message`, and `error_message` is either a string or null. The `error_code` is one of five values: `invalid_tool_input`, `unavailable`, `too_many_requests`, `execution_time_exceeded`, or `file_not_found`.

```json
{
  "type": "text_editor_code_execution_tool_result_error",
  "error_code": "file_not_found",
  "error_message": null
}
```

Base your logic on `error_code`, and log `error_message` only when it is not null. This object arrives as the `content` of a `text_editor_code_execution_tool_result` block.